Customer feedback in the Craft.io product management platform is reachable from Claude through tools named for what they do. `create_feedback` is for creating feedback, `get_feedback_item` and `list_feedback_items` for reading it, and `add_feedback_comment` for commenting. Bulk work has `bulk_update_feedback_items` and `bulk_manage_feedback_connections`. These tools are part of the Craft.io MCP (Model Context Protocol) server listed in the Claude marketplace.